**Can an "update" permission remove memories?**

*A memory was deleted through the API in one of our stores. I thought only a delete permission could authorize that. Claude Models on Google Cloud (Anthropic managed).*

`memoryStores.update` is what authorizes it. The permission, part of `roles/claude.admin` and `roles/claude.user`, covers five routes:

```text
POST   /v1/memory_stores/{memory_store_id}
POST   /v1/memory_stores/{memory_store_id}/memories
POST   /v1/memory_stores/{memory_store_id}/memories/{memory_id}
DELETE /v1/memory_stores/{memory_store_id}/memories/{memory_id}
POST   /v1/memory_stores/{memory_store_id}/memory_versions/{memory_version_id}/redact
```

A holder can edit the store, create or change a memory, delete a memory and redact a memory version. `memoryStores.delete` has a different job: it authorizes deleting the whole store. `roles/claude.viewer` lacks both permissions.